Take an application on Claude Platform on AWS that uploads files, lists them, removes old ones, and occasionally looks up models. Each call maps to one AWS IAM action in the `aws-external-anthropic` namespace.

| Task | Route | IAM action |
| --- | --- | --- |
| Upload a file | `POST /v1/files` | `CreateFile` |
| List files | `GET /v1/files` | `ListFiles` |
| Remove a file | `DELETE /v1/files/{id}` | `DeleteFile` |
| List models | `GET /v1/models` | `ListModels` |
| Read one model | `GET /v1/models/{id}` | `GetModel` |